**Q: Two small things for an MCP app widget: how does a user save a file from it, and how do I make the iframe's height follow my content?**

The `App` class from `@modelcontextprotocol/ext-apps`, which the widget uses to talk to the host (the chat application rendering it), handles both. The `build-mcp-app` skill in the `mcp-server-dev` plugin lists them as follows.

For files, call `app.downloadFile({name, mimeType, content})`. The download is host-mediated, and `content` is base64.

For height, pass a third argument when constructing the object: `new App(info, caps, {autoResize: true})`. With that option set, the iframe's height tracks the rendered content.